Priya runs platform operations at a logistics company. Her team is retiring an old tracing backend, and she wants the Claude API to forget about it entirely, including the list of workspaces whose traces were going there. She wonders whether she has to detach each workspace first.

The call she needs is Delete a Telemetry Destination, one of the Claude API's beta organization endpoints. A telemetry destination is a place the API sends spans (trace data) for the workspaces it covers. The endpoint is:

```
DELETE /v1/organizations/telemetry_destinations/{destination_id}
```

One request removes the destination together with its workspace list. Priya fills in the destination's ID, which looks like `tdst_...`. She should be sure before sending it, because a deleted destination can't be read, listed, or restored afterward.